**Q: I came across "Helena by Enrich Labs" in the Claude marketplace. What is it, in plain terms?**

Helena by Enrich Labs is a plugin listed in the Claude marketplace under the tagline "Your AI marketer for paid ads, SEO, email, social, and analytics." Its listing says that it connects Claude to an autonomous AI marketing agent named Helena. That agent plans growth marketing and also executes it, working across the channels you have connected, and you direct the work from a single chat. The listing describes four kinds of work in detail: paid advertising, search engine optimization (SEO), social media publishing and cross-channel analytics.